# Streaming versus listing a session thread's events

Suppose a subagent in a Claude Managed Agents multiagent session (beta) returned a surprising report. The primary thread carries only the critical events proxied from other threads, so the agent's reasoning and tool calls have to be read from its own session thread. The Python SDK offers two ways to do that.

**Listing looks backward.** It pulls the thread's complete history of past events, which suits an investigation after the work is over.

```python
for event in client.beta.sessions.threads.events.list(
    thread.id,
    session_id=session.id,
):
    print(f"[{event.type}] {event.processed_at}")
```

The output is a timeline of event types with their `processed_at` values.

**Streaming looks forward.** It follows the thread while the agent works and does not replay earlier events. Every thread has a stream of its own at `/v1/sessions/{session_id}/threads/{thread_id}/stream`.

```python
with client.beta.sessions.threads.events.stream(
    thread.id,
    session_id=session.id,
) as stream:
    for event in stream:
        match event.type:
            case "agent.message":
                for block in event.content:
                    if block.type == "text":
                        print(block.text, end="")
            case "session.thread_status_idle":
                break
```

This loop writes out the text of `agent.message` events and leaves once the thread goes idle.

Text previews belong to the streaming side. A thread stream takes `event_deltas[]`, just as the session-level stream does, and then previews the subagent's text during generation. The scope is one thread per connection. Setting the parameter on the session-level stream will not reveal a child's previews, so an interface that shows three subagents writing at once needs three thread streams.